# Where exported prompts wait before delivery

Between a Messages API request and the arrival of its trace at a destination, the prompts and responses being exported sit nowhere but in the Claude API's memory. Turning on OpenTelemetry does not alter how Claude Managed Agents retains data, and that product is ineligible for the arrangement described here. For Messages API traffic, the memory-only handling is how Full content tracing works for an organization that has zero data retention, so such an organization can still select that mode.